**Getting file content when listing memories**

To see the text inside the files an agent saved, request the full view when you list the memory store. In Claude Managed Agents, a memory store holds text files that persist across sessions; it is a public beta feature whose API may change. The Anthropic Python SDK call takes the store ID, and adding `view="full"` brings each file's content back in the response.

```python
# store was returned by client.beta.memory_stores.create(...)
page = client.beta.memory_stores.memories.list(store.id, view="full")
```